A startup founder running dozens of transcription bots assumes that, for Zoom meetings restricted to signed-in users, each bot must borrow a credential from someone attending. She is dreading the work of collecting them.

The bot authentication reference in the Zoom plugin (Anthropic's knowledge-work-plugins repository) names this as a common mistake. The credential is the ZAK token, or Zoom Access Key, and any Zoom account's ZAK satisfies the "Only Authenticated Users" requirement. It does not have to come from a participant.

The reference advises creating one service account, such as `meeting-bot@company.com`, for all bots. There is no concurrency limit, and a single service account can generate unlimited ZAK tokens. One case differs: starting a meeting as host while the host is absent calls for the host's ZAK.